The decision about what Claude may do inside a customer's systems always stays with the customer's own side when Claude authenticates by identity token. What varies is who accepts the token: a service the customer runs, AWS, Google Cloud, or the customer's OAuth 2.0 server. These correspond to the Gateway, AWS role, Google Cloud identity, and Authorization server connection types, the four that Federated agent access offers in Claude Tag.